**I installed the Zoom plugin for Claude and have my OAuth token ready. Where do I put it so the whiteboard connector picks it up?**

Put it in the environment variable `ZOOM_WHITEBOARD_MCP_ACCESS_TOKEN`. That is where the bundled Whiteboard MCP connector in the partner-built Zoom plugin (GitHub repository anthropics/knowledge-work-plugins) expects its token. The plugin's README says to export bearer tokens before using the bundled MCP servers, and its line for Whiteboard is:

```bash
export ZOOM_WHITEBOARD_MCP_ACCESS_TOKEN="your_zoom_user_oauth_access_token"
```

This variable is distinct from `ZOOM_MCP_ACCESS_TOKEN` and `ZOOM_DOCS_MCP_ACCESS_TOKEN`, the README's other two token variables. The plugin's `zoom-mcp/whiteboard` skill advises starting with a user OAuth token that has Whiteboard scopes.